Anthropic Sandbox Runtime (srt) on Windows (alpha) keeps two blocks in place even after loopback is opened with `network.allowLocalBinding`. Connections to any non-loopback address stay blocked, and that includes the machine's own LAN address. One loopback port, `1`, also stays blocked, so that the sandbox can check its own fence, the network boundary around sandboxed commands.